Forecasting cash requires knowing who owes what, what must be paid out, and how late each customer tends to pay. The last of these, a per-customer mean lag with its standard deviation and payment count, comes from PayPal settlements in the cash-flow-snapshot skill's worked example. The first two come from QuickBooks, as accounts receivable aging and as recurring accounts payable such as payroll, rent and software subscriptions. The skill is part of Anthropic's Small Business plugin.